**Largest file size (MB)** sets the size limit for files checked by Inference hooks, the Claude Enterprise feature that asks your AI security server for verdicts. File checks are in beta. The field starts at 30, which is also its maximum, and takes whole numbers down to 1. Each MB in this field is 1,048,576 bytes. The limit is tied to **Check files**: once that switch is turned off, your size limit no longer applies.